# Glossary: The Terms on Claude Fable 5's Spec Sheet

Each entry defines a term used to describe Claude models and gives the value for Claude Fable 5 (`claude-fable-5` on the Claude API).

**Adaptive thinking.** A mode in which the model itself judges how much thinking a request deserves. On Claude Fable 5 it is always on, and the effort parameter is the developer's way to steer it.

**Extended thinking.** The manual mode, set through `budget_tokens`, found on earlier Claude models. It is a different mechanism from the adaptive thinking that Claude Fable 5 uses.

**Default effort.** The value that the effort parameter takes on the Claude API when a request leaves it out. Claude Fable 5 and Claude Fable 5.2 default to `high`. Claude Opus 5.6, Claude Sonnet 5.6 and Claude Haiku 5.5 default to `medium`. A model with no listed default does not support the parameter.

**Context window.** For Claude Fable 5, 1M tokens. On the current tokenizer, which arrived with Claude Opus 4.7, that amounts to roughly 555k words or 2.5M Unicode characters. Models that predate this tokenizer fit about 750k words into 1M tokens. As a further reference point, 200k tokens is roughly 150k words.

**Input and output types.** Claude Fable 5 reads text and images, and it writes text.

**Reliable knowledge cutoff.** The date through which a model's knowledge is most extensive and reliable. For Claude Fable 5 this is January 2026.

**Training data cutoff.** A separately listed date, which for Claude Fable 5 is also January 2026.